**Worked example: an Organization Owner adds the scvi-tools skill for a spatial transcriptomics lab**

Priya is the Organization Owner for a research lab that uses Claude.ai on a Team plan. The lab's scientists analyze spatial transcriptomics data and have asked for help with deconvolution. She identifies the scVI-Tools skill bundle, a Claude skill for deep learning-based single-cell analysis, because it covers four models for spatial transcriptomics deconvolution: DestVI, Tangram, cell2location and Stereoscope. The lab fits the audience well. The bundle is particularly useful to researchers in spatial transcriptomics, scATAC-seq, multi-batch experiments or multimodal assays (CITE-seq, multiome) who need guidance on selecting a model, tuning its parameters and following best practices.

Priya begins by downloading the ZIP file for the scvi-tools skill.

Before uploading anything, she checks the organization's configuration. She opens Organization settings, types "Skills" into the search and clicks the first result. Two switches matter here, one for skills and one for code execution. She finds the skills switch on and the code execution switch off, so she turns code execution on, since both have to be on.

The upload comes last. Priya opens her organization's skills and plugins, selects the add button at the top, and uploads the ZIP file that she downloaded.

An Organization Owner on an Enterprise plan follows the same sequence: download the ZIP file, confirm both switches in Organization settings, and upload the file from the organization's skills and plugins.